**So I've been playing with my breakout agent in the Agent SDK workshop, and I'd love for it to hold on to things it learns and get better as I use it. Is there a component for that?**

Add the `memory` tool category. Among the pre-built tool groups in the Agent SDK workshop (anthropics/agent-sdk-workshop), it's the one meant for any agent that should improve over time. It provides two tools, `save_memory` and `list_memories`, and it writes to a file named `memory_store.json`.

`TOOL_CATEGORIES` in the breakout's Python `config.py` is a list, so `memory` can sit beside the categories that your agent uses for its main job:

```python
TOOL_CATEGORIES = ["support", "memory"]
```

The full tool names are `mcp__memory__save_memory` and `mcp__memory__list_memories`.